**Send file content** is the setting that decides whether an Inference hooks file check (beta, Claude Enterprise) passes a file's content to the organization's AI security server. The request for a claude.ai upload, called a file frame, includes the content only while this setting is on. Sensitivity labels are part of the frame either way, so security teams can check Microsoft Purview sensitivity labels (MIP labels) without inspecting the full file.